An agency developer has four client projects on his desk, all connecting to Zoom: a nightly back-office job, a customer-facing website, a phone app and a command-line utility. He hopes one login method fits them all. The Zoom plugin's authentication-flows guide, in Anthropic's knowledge-work-plugins repository on GitHub, matches each kind of project to its own OAuth flow:

- Server-to-Server OAuth is for backend automation, bots and integrations, so it fits the nightly job.
- Authorization Code is for user-facing web apps, which covers the website.
- Authorization Code + PKCE is for SPAs (single-page apps) and mobile apps, so the phone app uses it.
- Device Code is for TV/IoT devices and CLI tools, which covers the command-line utility.

These four are the supported flows that the guide lists, and each of his projects lands on a different one.